Finding out where an agent got stuck in session `session_01...`, or which of your recent agent sessions errored, takes no integration code of your own. The same holds for sending every PDF in `./reports` to the Files API and getting the IDs back. Hand these jobs to Claude Code. Provided the `ant` CLI for the Claude API is installed and authenticated, it issues the commands, reads their structured output and finishes the task from the results.